**Do success, failure and timeout each fire their own closing event for a workflow run?**

They share one. However a workflow run ends in Claude Managed Agents (beta), the closing event is `workflow_run.status_ended`, and no other `workflow_run.*` event for that run comes after it. A workflow run here is one execution of a program that the agent wrote to run other agents.

A running run ends in five situations: the workflow completes, it fails, its lifetime passes, the agent stops it, or the session is archived. To tell outcomes apart, branch on the event's `result` (`Result` in C# and Go). Its `type` is `completed`, `stopped` or `error`; for example, a run whose lifetime passed has an `error` result of type `timeout_error`.